Claude Fable 5, Claude Fable 5.1 and Claude Fable 5.2 keep thinking blocks from previous assistant turns by default on the Claude API. Claude Mythos Preview, Claude Mythos 5, Claude Mythos 5.1 and Claude Mythos 5.2 do the same. On all seven models, a kept block counts toward the context window exactly as any other input token does. The default can be overridden with thinking block clearing.